If you created a scheduled task from a Claude Code project and want to find it again, look in that project: the task appears in its **Scheduled tasks** view. Projects are the Claude Code feature for ongoing work coordinated by Claude across parallel cloud sessions. The tasks in question are cloud scheduled tasks, a research preview feature that used to be called routines and is offered on Pro, Max, Ultra, Team, and Enterprise plans.